An analyst's run proved a bound and then aimed at a stronger one that it never reached. He fears that the proved bound will be buried under the failed attempt.

The math-proof plugin's `siege` skill for Claude Code keeps a ledger of claims, in which a [GOAL] line records the target and [AUDIT] lines certify its proof. Its DRAFT BRIEF gives the judge sub-agent a fallback rule with two conditions. First, the newest [GOAL] line is not PROVED, or it is PROVED but not certified by two [AUDIT] lines and its written proof does not survive the judge's own check. Second, the ledger holds, in force, a PROVED [GOAL] line for a different claim, one that was reached and then raised. That proved goal then becomes the main claim of `proof.md`. If there are several, the most recent is used.